A developer who wants a Claude application to be reliable faces two separate questions. The first is how to make a prompt better, and the techniques that answer it are called prompt engineering. The second is how well the resulting prompt performs in practice, and measuring that is called prompt evaluation. One discipline improves prompts while the other gauges them, and reliability depends on understanding both.